**What ships inside Conversations & SMS for GoHighLevel? Connector, skills?**

The plugin bundles one connector and eight skills. The connector, Makebox Ghl, connects to `mcp.makebox.ai`. Each skill handles one kind of GoHighLevel task, and the eight are:

- `comment-for-team`
- `export-messages`
- `more-gohighlevel-tools`
- `reply-in-conversation`
- `schedule-message`
- `summarize-conversation`
- `tidy-inbox`
- `use-message-templates`

Seven of them deal with conversations and messages: internal comments, exports, replies, scheduling, summaries, inbox state and templates. The eighth, `more-gohighlevel-tools`, reads or changes the parts of GoHighLevel other than conversations. Conversations & SMS for GoHighLevel is a MakeBox plugin listed on the Claude marketplace.